**Production hits thinking mismatches on the Claude API, but my logged conversations look identical turn to turn. We log from our Message objects. What am I missing?**

Your log comes from the wrong layer. The preserved-thinking prefix check, which verifies that the conversation before a replayed `thinking` block is unchanged, runs on the request as you sent it. When an application stores turns in ORM or domain objects and serializes them again, that re-serialization can be the edit the check catches. A capture rebuilt from those same objects hides it, so the turns appear to match. Record the requests at the HTTP layer instead, and use those captures for the diagnosis.